# Overheard at a desk: where does the prose go?

Two developers are writing files for `ant apply`, the `ant` CLI command (version 1.30.0 or later) that creates and updates Claude API resources from files.

**Mina:** This whole agent is `agents/summarizer.md`?

```markdown
---
name: Summarizer
model: claude-opus-5-6
---

You are a helpful assistant that writes concise summaries.
```

**Tomas:** All of it. The frontmatter is the configuration, the sentence underneath becomes the agent's `system` prompt, and sitting in `agents/` marks it as an agent.

**Mina:** What decides which keys I can put in a resource file?

**Tomas:** The create endpoint for that kind. The file holds the request body you would send there, in YAML, JSON or Markdown.

**Mina:** Suppose I write an environment in Markdown. It has no system prompt.

**Tomas:** Its prose fills `description`, and a memory store works the same way. For a deployment, the prose is the message that begins every session.

**Mina:** Then I'll write our vault in Markdown with a paragraph explaining it.

**Tomas:** That file would be refused. A vault takes `display_name`, optionally `metadata`, and nothing else, so there is no text field to receive your paragraph. A YAML file in `vaults/` avoids the problem. Check your CLI too, since vault files need version 1.34.0 or later.

**Mina:** And a skill can be YAML?

**Tomas:** No, skills are the one kind without a format choice. A skill is a directory with `SKILL.md` at its root, such as `skills/pr-summary/SKILL.md` with `name` and `description` in its frontmatter, and the directory is uploaded as one bundle.